A technical writer has no access to the code repository her engineers use, but she shares a channel with them and with Claude. She wonders whether Claude could read the repo for her.

In Claude Tag it can, provided the channel's profile grants Claude that permission. The agent identity model, in which Claude holds its own admin-defined access, replaces the question "what can this user do?" with "what can this agent do in this compartment?" That departs from per-user Access Control Lists, where permissions are set for each person. A channel member without direct access to a repo can ask Claude to read it when the channel's profile allows it.

Anthropic calls this unusual, and says it thinks the change is a necessary step toward an access model that works for autonomous, multiplayer agents.